Nadia, a marketing coordinator, uploaded her company's brand rules to Claude as a reusable package. She then asked for a presentation and got slides that ignored those rules.

Her package is a custom skill, which teaches Claude a specific workflow. When Claude isn't using a skill, there are four things to try. First, she verifies in Customize > Skills that the skill is toggled on, since a disabled skill isn't available to Claude. Second, she checks that the skill's description field clearly explains when it should be used. Third, she makes sure the instructions inside the skill are clear and well-structured.

The fourth fix is in the request itself. Nadia can be more explicit and write, for example, "Use my brand guidelines skill to create a presentation."